One approver named on two findings is still one escalation target. If a contract review tags the CISO on two separate issues, the count of targets goes up by one, because names are de-duplicated. The names come from the review memo itself, either from the routing / escalation block at its end or from "escalate to [X]" tags attached to individual findings. Claude makes this tally ahead of writing anything for the business stakeholder, as the first reconciliation step of `stakeholder-summary`, a skill in the commercial-legal plugin of Anthropic's claude-for-legal repository.